Grace approved the Claude Desktop package in AppLocker and considers application control finished for her court system's Claude for Government rollout. Her Windows devices also enforce executable rules, though, and the endpoint security product has path-based rules of its own.

One more allowance is needed. Claude Desktop runs Chat conversations, Cowork tasks and Code sessions through an agent helper, `claude.exe`, which is a separate executable signed by Anthropic. With the standard installer, the app downloads it to each user's profile, outside the package. Wherever AppLocker executable rules, App Control for Business, or endpoint security software with path-based rules apply, the helper must be allowed by publisher in addition to the package. Grace therefore adds publisher-based allowances for `claude.exe` in her AppLocker executable rules and in the endpoint security product.